The `build-zoom-rest-api-app` skill in the partner-built Zoom plugin (anthropics/knowledge-work-plugins) has three core concept guides. API Architecture (`concepts/api-architecture.md`) covers REST design, base URLs, regional routing, the `me` keyword, ID vs UUID and time formats. Authentication Flows (`concepts/authentication-flows.md`) covers the OAuth flows: S2S (Server-to-Server), User, PKCE and Device Code. Rate Limiting Strategy (`concepts/rate-limiting-strategy.md`) covers limits by plan, retry patterns and request queuing.